**Width, balance and depth as design goals**

When individual samples are noisy, running more of them and adding scaffolding pays off; when every sample is already strong, effort is better spent on tougher adversarial checking. That contrast separates two ends of a tier scheme, with a balanced configuration in the middle. Width and scaffolding go to Haiku, balance to Sonnet, and depth with a harder adversarial pass to Opus. The scheme belongs to the model tier defaults of math-olympiad, the Claude Code plugin for competition math found in the anthropics/claude-plugins-official repository.